**I thought `anthropic-user-profile-id` meant "charge this customer." So on requests my company pays for, it has to come off, right?**

No, leave it on. In Linked billing (Claude Platform OAuth, beta), that header attributes a Claude API request to the customer's user profile so that it counts in the profile's usage, no matter who pays. The Python SDK fills it in from the `user_profile_id` parameter. The payer is decided by `billing_policy` in the request body, and that is the only piece you change: omit it, or set its `bill_to` to `"self"`, and your organization pays. One exception applies. If Anthropic has limited your organization to billing customers, the Claude API refuses these operator-paid requests with `linked_billing_required`.